# Annotated script: a first run against Claude Tag Bundle domains (Python SDK)

The script below adds a domain entry, a rule that allows or blocks Claude's requests to named hosts, and then prints what the Claude Tag Bundle holds. It works only for Claude Enterprise organizations, because the Claude Tag API is restricted to them. The API is in beta under the header `experimental-claude-tag-2026-10-21`.

```python
import anthropic

client = anthropic.Anthropic()  # (1)

domain = client.beta.organization.claude_tag.bundles.domains.create(
    "capp_011CZkZjLP1cWxj5EtMmdgbq",  # (2)
    match={"hosts": ["status.example.com"]},
    action={"type": "allow"},  # (3)
)
print(domain.id)  # (4)

domains = client.beta.organization.claude_tag.bundles.domains.list(
    "capp_011CZkZjLP1cWxj5EtMmdgbq"
)
for item in domains:  # (5)
    print(item.id, item.match.hosts)
```

**(1)** Beyond the general Claude Tag API prerequisites, `ANTHROPIC_API_KEY` must hold an Enterprise Admin API key. Creating needs the `write:claude_tag` scope and listing needs `read:claude_tag`, so this script needs both.

**(2)** The first argument is the Bundle's `capp_` ID. The Bundle must also be attached to each channel or workspace where its entries should apply.

**(3)** Given only hosts, an allow entry permits `GET`, `HEAD`, and `OPTIONS` on port 443 and nothing more. If the channel's environment, the sandbox that Claude works in, already allowed the host, this narrower rule can remove access.

**(4)** The call returns the entry itself. Its `type` is `bundle_domain`, its `id` begins with `apr_`, and it also has `bundle_id`, `match`, `action`, `read_only`, `created_at`, and `updated_at`. Defaults come back filled in: `ports` is `[443]`, while `path_patterns` and `condition` are `null`.

**(5)** The list is paginated and ordered newest first, and the loop fetches further pages automatically. To read a single entry later, pass its `apr_` ID and `bundle_id` to `client.beta.organization.claude_tag.bundles.domains.retrieve`.